**Profitability and liquidity measures in the analyzing-financial-statements skill: which ones?**

Five measures make up the profitability group in the analyzing-financial-statements skill, a custom skill in Anthropic's claude-cookbooks repository. They are ROE (return on equity), ROA (return on assets), gross margin, operating margin and net margin. The liquidity group is smaller, with three: the current ratio, the quick ratio and the cash ratio. The skill calculates and interprets all eight from the financial statement data it is given. These are two of its six categories, next to leverage ratios, efficiency ratios, valuation ratios and per-share metrics.